The **Created by** column identifies who started each Claude Managed Agents (beta) session. It belongs to the session list at `platform.claude.com/sessions`, the Claude Console's Sessions page. That list covers every session in the workspace and also gives each one's status, agent, token usage, cost and creation time, so the creator can be read alongside those details.